Customer success, product, sales and marketing teams at tech and subscription companies often need to understand why people subscribe, remain customers or cancel, and some want that answer within days instead of after a quarter. Those are the teams that the Perspective AI listing in the Claude marketplace says the connector was built for. Perspective AI gathers the answer through AI-moderated interviews.